Priya, a freelance developer, pasted the string that her script uses to call Claude straight into the source file "just for now" and was about to push the project to a public GitHub repository. She assumed that a leak would only be embarrassing.

That string is her Claude API key, and it works as a digital key to her Claude Console account. It behaves much like a credit card number: whoever obtains and uses it incurs charges on her behalf. Her near miss is also one of the most frequent causes of leaks. Developers often commit plaintext keys to public GitHub repositories by accident or type them into third-party tools, which can lead to unauthorized access and abuse of the account. Before pushing, Priya should take the key out of the file and pass it to the script through an environment variable instead.